Carlos, an operations assistant, notices that Claude handles "tomorrow at nine" in his local time without being told. He then asks for lunch spots nearby and assumes the app has already passed along where he is.

The app passes along only part of that. Claude Desktop on third-party platforms (3P) tells Claude each user's time zone, so that it can work with the user's dates and times. It doesn't tell Claude the user's city or region. That holds whether the **Location metadata** switch in **Settings > Privacy** is on or off.

For the lunch question, Carlos names his city in the message. Changing the switch wouldn't supply it. In Claude Desktop 20.10192.0 or later, turning **Location metadata** off keeps the time zone from Claude, although in a task or a Code session on his computer Claude can still find it from the clock.